**Can my deal team get a status update without leaving our channel?**

Four of us are working one account, and the picture is split between our CRM and our own chat. Is there an Anthropic tool that pulls those together?

**Answer:** Claude Tag does this. It is Claude added to a channel, where people address it as @Claude. Once your CRM is connected to that channel, your team can ask where the deal stands right there. Claude builds its reply from two places: the CRM record, and what your team has said about the account in that channel. The CRM connection is the condition to check first, and Claude sees only the CRM data available to the login your admin connected.